**Where an agent's context goes on Claude Platform**

An agent built on the Claude API spends its context window on more than the user's messages. The definitions of the tools it can call take up space, and so does each `tool_result` block, the block that carries a tool's output back to Claude. These results pile up as turns go by. An agent with a large tool list, or one that runs for many turns, can use up all available context while its task is still unfinished.

Claude Platform has four ways to manage this bloat, and each one acts on a different source of pressure:

- **Tool search** cuts the tool definitions that are loaded upfront.
- **Programmatic tool calling** cuts the number of `tool_result` roundtrips.
- **Prompt caching** cuts the token cost of sending the same tool definitions repeatedly.
- **Context editing** clears old `tool_result` blocks out of the history.

Choosing among them starts with finding where the tokens are going. One distinction matters here: prompt caching leaves the token count in the context window unchanged. It lowers what later requests pay for those tokens, so it helps with the bill and does nothing for an agent that is running out of room.

The four approaches are not mutually exclusive. Since each handles a separate part of the problem, a single long-running agent might rely on tool search to load fewer definitions, on prompt caching to spread the cost of the definitions that remain, and on context editing to trim stale results as the conversation lengthens.